**How Claude authenticates to your systems without credentials in its sandbox**

Claude can call a connected system from a Slack channel session even though the credential you provisioned is never placed in the sandbox where the session runs. The credential is attached outside, at the boundary, at the moment a request goes out and matches a rule. In Claude Tag, the component that attaches it is Agent Proxy, which stands between the sandbox and external hosts. The proxy fetches the credential from a separate location, the credential store.